Four abilities are on the wish list for a sports-statistics chatbot: searching the web, reading a given page, running calculations and finding the right function in a large catalog. The developer doesn't want to host any of this, and he expects to hunt down a beta header for each one.

The Claude API covers all four with server tools, which run on Anthropic's infrastructure, and none of these four needs a beta header. He chooses a `type` for each entry in the `tools` array:

- Web search: `web_search_20260318`, `web_search_20260209` or `web_search_20250305`
- Web fetch: `web_fetch_20260318`, `web_fetch_20260309`, `web_fetch_20260209` or `web_fetch_20250910`
- Code execution: `code_execution_20260521`, `code_execution_20260120` or `code_execution_20250825`
- Tool search: `tool_search_tool_regex_20251119` or `tool_search_tool_bm25_20251119`

Supported models vary by tool and by tool version, so he should confirm compatibility for the model his chatbot targets.